**Default privacy of a thread in a Claude personal project**

A thread in a Claude personal project is private until its owner shares it. The Claude changelog entry of November 13, 2026, which introduced link sharing for these threads in beta on Pro and Max plans, states it this way: "A thread stays private until you share it." Sharing by link is the step that opens the thread to other readers.